A word-guessing game keeps the secret word in its system prompt, with a rule that Claude must not reveal it. The developer condenses long games and is thinking of showing players the resulting text as a recap.

He should not display it. On-demand compaction (Claude API beta `compact-2026-09-04`) returns a readable summary that replaces earlier messages, and that summary can still contain confidential values, so it should not be shown to end users.

On Claude Opus 5.6 and Claude Sonnet 5.6, the default summarization prompt tells Claude to omit values that the system prompt or system messages say not to reveal, to keep the rule protecting each one, and it permits what the user shared. Custom `instructions` replace that prompt, so his own should say the same:

```json
{
  "compaction": {
    "type": "summarize",
    "instructions": "Summarize this game. Leave out values the system prompt or system messages say not to reveal, but keep the rule protecting each. You may include what the user shared. Do not call tools."
  }
}
```